Hand edits in the Properties or Code panel aren't possible on React or plain HTML pages moved from standalone Claude Design into Claude, though the pages open and run. The remedy is a new artifact, which Claude creates without altering the original page; it counts toward usage limits and may lose behavior like sorting, so test a single page first. With edit access, preferably on a computer using Chrome, Edge or Claude Desktop, click "Convert to Artboards," "Convert to Slides" or "Convert to Doc," whichever appears. When none does, ask Claude in a chat to rebuild the page as a new design.